**Archiving sessions after an approval policy change**

Archiving is how existing sessions are handled when an agent's approval policy changes in Claude Managed Agents on Amazon Bedrock (beta). An agent update, such as a switch to the `always_ask` permission policy that makes each tool call wait for approval, doesn't reach sessions that already exist. Archive each existing session of the updated agent and start a new one. Do the same for each existing session of a coordinator, the multiagent type on Amazon Bedrock, that lists the agent.